Dana runs operations at a small travel agency and is evaluating an agent in which Claude types into a browser-based booking system. She asks the contractor building it whether someone has to describe the screen to Claude after every step so that it can keep its place.

Nobody has to narrate the screen. Computer use tools, which let Claude click buttons and type text in an interface, automatically return a screenshot after each action. Claude uses these visual snapshots for two purposes: to understand the new state of the environment and to gauge its progress toward completing the task.

After Claude types into a text box on Dana's booking form, for example, the returned screenshot shows what the box now displays. This feedback is a form of environment inspection, the practice of letting Claude observe the results of its own actions instead of operating blindly.